Who approves a tool call at 4 AM, when a cron-triggered agent session pauses and no client is connected? Unless the developer has built something to respond, nothing does, and the run stays stuck indefinitely. Claude Managed Agents scheduled deployments (beta) expect the answer to come from a webhook handler, and the event to handle is `session.status_idled`. That event alone is not enough for sessions with async tools, because it might not be sent for a call awaiting approval. Cover that gap by also listing the events of `running` sessions.